Last winter a contributor taught an aquarium-care adviser to shorten old messages in long chats. The answers stayed good, so nobody looked further. The app's Claude API costs had been checked only once, on the day that reuse of its prompt was first set up.

This is the typical way prompt caching fails: a regression after a working first implementation. Caching is a prefix match, so a change anywhere in the prefix invalidates everything after it. A history-rewriting feature like this one, a new dynamic field in the system prompt, or a tool list that stopped being deterministic misses the cache on every request, and it can go unnoticed for months because requests still succeed.

The team should recheck the response's `usage` fields whenever prompt-assembly code changes, looking at `cache_read_input_tokens`, `cache_creation_input_tokens` and `input_tokens` after the change ships.